**The network path from a runner to the Agent Proxy**

A Claude Code self-hosted runner connects straight to the self-hosted Agent Proxy (public beta), with nothing like a corporate egress proxy routing that connection. An organization that runs such an egress proxy keeps it out of this path. When runners are placed under the egress rule, which restricts them to the destinations it allows, one environment variable is left without a value on them: `HTTPS_PROXY`.